Agents writing most of the code while engineers build and maintain the agentic loops and decide when to step in, steer or raise a concern: this is the "software factory" vision of Mike Aidane, Doctolib's VP of Platform Engineering. Anthropic's Claude Code case study gave the healthcare company's next steps in order. First came a risk-based model in place of line-by-line code review, with AI judging how much scrutiny a change needs. After that, Doctolib planned to address the stages that follow review, namely deploying and validating code.